**Two Claude features a Free account cannot try**

A learner with a Free Claude account can take the Claude 101 course on Claude Academy but will meet features that cannot be tried hands-on without paying. Two of them become available on any of the Pro, Max, Ultra, Team, and Enterprise plans. Those two features, which the Free plan leaves out, are Cowork and Research.